**A 400 error after moving from Claude Sonnet 5.5 to Claude Opus 5.6**

A Messages API request that skipped up-front thinking on Claude Sonnet 5.5 fails with a 400 error once its model ID becomes `claude-opus-5-6`. The cause is the thinking type behind that behavior, `between_tools`, which Claude Opus 5.6 rejects. This field triggers the failure:

```json
"thinking": { "type": "between_tools" }
```

Removing `thinking` from the request clears the error, and so does writing `"adaptive"` as the type in place of `"between_tools"`.